Having prototyped a wedding-venue inquiry responder against the Claude API directly, a solo developer is asked by her client to run it inside the client's AWS setup. She wants to know what changes and which library to use.

Claude on Amazon Bedrock fits, and calling it differs slightly from calling the Claude API directly. The starting requirement is an AWS account with programmatic access configured. From there she has two routes. Anthropic's client SDKs support Bedrock, so she can stay with one of those. She can also use an AWS SDK such as `boto3` directly, installed for Python with:

```bash
pip install "boto3>=1.28.59"
```

If she picks an Anthropic SDK and a Claude model numbered 4.6 or lower, she needs the last major SDK version before API version `2026-10-21`, because those models don't support that version on Bedrock.